Two configuration problems on Claude Managed Agents on Amazon Bedrock produce the same outcome in Terraform. Either the Bedrock project given in `workspace_id` is missing, or Claude Managed Agents isn't available to the AWS account in the chosen `aws_region`. The Anthropic provider then halts any run that reads or deletes a resource, leaves that resource in Terraform state, and reports `Cannot tell whether the resource exists`.